**Removing, then adding: prompt edits that make Claude Sonnet 5.5 search**

Tool-discouraging wording, such as "only use tools when strictly necessary" or "minimize tool calls," is the first thing to delete when Claude Sonnet 5.5 answers from training knowledge instead of searching. The second edit applies only if the product gives the model a search tool. In that case, add this to the system prompt:

```text
Use the search tool to check specifics that may have changed since your training, such as what is allowed, required, or charged, even when you feel confident. For researched work such as a report or a comparison, gather current sources rather than writing from your training knowledge.
```